For past reads of a Claude Design project, the Compliance API feed (`GET /v1/compliance/activities`) can show what gave the reader access. Someone reaching a design system indirectly through a project that uses it is marked "design_system_reference", an authorized agent "trusted_service", a visitor admitted by org-wide link sharing "org_link", an individually invited member "member_grant", and the project's owner "owner". This detail lives in the optional `access_via` field of `design_project_viewed`. Because that type is retired, content reads are no longer recorded and only older events carry it.